**Why a lost-connection notice vanished from a Slack thread**

You may see Claude say in a Slack thread that it lost its connection, then find the notice gone later. The disappearance means the machine running the thread's session came back, and there is nothing left for you to do. This is how Claude Tag handles its disconnect message when the original machine returns: Claude takes the message out of the thread.